**Q: My plan was to put a text box at the bottom of my MCP App so people can type follow-ups like "redo this chart by region." That seems like the most convenient spot, right?**

Leave that box out. An MCP App, the interactive interface that appears in a Claude conversation, should push that kind of request to Claude's chat input. The chat input is the place for text entry and freeform input, follow-up questions, requests for clarification, and requests to modify, refine, or redo something. Navigation to a different context or topic goes there too, along with anything that benefits from Claude's interpretation. "Redo this chart by region" is both freeform text and a redo request, so the user should type it to Claude. Chat inputs that replicate Claude's own features are a pattern to avoid in MCP Apps.